**Two places where an MCP client looks for endpoints and capabilities**

To learn values such as `authorization_endpoint` and `token_endpoint`, a client downloads metadata from the authorization server it has chosen. That document may be published through OpenID Connect Discovery or through OAuth 2.0 Authorization Server Metadata (RFC 8414), so handling only one of the two is not enough, and the lookup order is fixed by the specification. In the Model Context Protocol (MCP, version 2026-07-28, HTTP transports), this step is authorization server discovery.